# Briefing: who can use Background mode and what it is for

**What was announced.** Anthropic introduced Background mode for computer use on September 2, 2026. Computer use is Claude's ability to operate apps directly, and the new mode has Claude do so on a Mac in the background, within Claude Cowork and Claude Code.

**What it follows.** Until that date, running computer use meant that Claude took over the user's screen, mouse, and keyboard. Anthropic now calls that earlier way of working Full control mode.

**What it is for.** By Anthropic's description, the intended tasks are those with no connector available. The company names an internal dashboard and a legacy portal as examples of that kind of task.

**Who is eligible.** At announcement, the release carried these conditions:

- Its status was beta.
- It was offered on the Pro and Max plans.
- The account type was individual.
- It ran in the Claude Desktop app, on macOS.

**Three questions to ask before using it.** First, is the account an individual one on Pro or Max? Second, is the work happening on a Mac through the Claude Desktop app? Third, does the task lack a connector? The first two questions cover availability in the beta, and the third covers the purpose that Anthropic states for the mode. A Pro subscriber on macOS who wants Claude to operate an internal dashboard that has no connector meets all three.